**`client.Beta.Deployments.Archive` in the Anthropic Go SDK**

`client.Beta.Deployments.Archive` archives a deployment. The beta method accepts a context, the `deploymentID` string and an `anthropic.BetaDeploymentArchiveParams` value, and it sends POST /v1/deployments/{deployment_id}/archive. Its return values are an `*anthropic.BetaManagedAgentsDeployment` and an error. The `client.Beta.Deployments` service in the Anthropic Go SDK has this method but no `Delete` method to go with it.

```go
// body is an anthropic.BetaDeploymentArchiveParams value
deployment, err := client.Beta.Deployments.Archive(ctx, deploymentID, body)
```